A fluent answer about a lease agreement is hard to trust if nobody can tell which clause it rests on. The Claude API addresses this by returning, alongside each claim Claude makes about a document you provided, the exact text that backs it up. A reviewer can then compare claim and passage directly, and an interface can display the passage to the end user. This capability is named citations, and it works on every active Claude model.